**Q: Leadership gave us a goal to "improve detection" and I honestly don't know where to begin. How do I make it concrete?**

Map your detection coverage against MITRE ATT&CK. Anthropic recommends this in "Preparing your security program for AI-accelerated offense", describing ATT&CK as a standard vocabulary of attacker techniques that most detection tools already use. The post argues that knowing which techniques you can detect, and which you can't, is more useful than a general goal to "improve detection." It also says where to start: prioritize coverage for lateral movement and credential access. Anthropic places this step among its ideas for reducing incident response time.